A radio equipment retailer shortened "antenna" when naming its agent's custom tool `ant__gain_calc`. The update meant to enable background batch jobs now returns a 400 error. Claude Managed Agents (beta, header `managed-agents-2026-04-01`) reserves the `ant__` prefix, and updates to an agent with such a custom tool fail until `tools` is sent without that name. The tool can be renamed or removed in the same update that turns on dynamic workflows, the programs that run many agents. This body removes it:

```json
{
  "tools": [{"type": "agent_toolset_20260401"}],
  "multiagent": {"type": "multiagent_20261001", "workflows": {"type": "enabled"}}
}
```

Listed agents need checking as well. A new session is refused with a 400 error when its own agent, or any agent in `workflows.predefined_agents` or `subagents.predefined_agents`, has a custom tool starting with `ant__`. Amazon Bedrock doesn't offer the `multiagent_20261001` type.